**Can the Claude Console show the prompt behind a request on Claude Platform on AWS?**

Prompts and responses are left out of the per-request log entries that the Claude Console keeps for Claude Platform on AWS. What an entry can tell you is metadata: the request's status, how many tokens it counted, which workspace and model it used, and when it ran. A user signed in as Developer cannot view these entries, since the Admin role is required. They are found on the **Logs** page.